**The case-brief skill: an overview**

Anthropic's GitHub repository anthropics/claude-for-legal includes a law-student plugin, and one of its skills is case-brief, invoked as `/law-student:case-brief`. A case brief is a tool for remembering what a case does, and this skill helps a law student produce one in the format that the student will actually use in their outline. Its argument can be a case name, a citation or the pasted text of a case. It is meant for requests such as "brief [case]", "what's the holding in" or "case brief", and for the moment a student simply pastes a case.

Work starts with context. The skill loads `~/.claude/plugins/config/claude-for-legal/law-student/CLAUDE.md`, which holds the student's outline and brief preferences (format and depth) along with their learning style.

Two principles then shape what happens. The first is a hard rule called "don't brief it for me", resting on the claim that "A brief you didn't write is a brief you won't remember." Every mode therefore defaults to scaffolding: Claude produces a template with questions, the student fills in each part, and the skill reviews the result, pushes back and suggests what is missing.

The second principle concerns accuracy. Briefs state holdings, rules and reasoning, and the skill reasons that getting these wrong turns a student's outline into a false map. It holds that a brief built on a guess and the student's good faith is worse than no brief, so it tells Claude to lean toward "I'm not sure — read it yourself" instead of inventing.